**How much failure handling does this integration need?**

The amount of handling code depends on a design choice. Consider an app on Claude Haiku 5.5 that resends thinking blocks. If it never alters `system`, `tools`, or earlier turns, its code produces no prefix check failures; that is an append-only integration. If it does alter them but wants every failure to surface as a catchable 400, it sends `prefix_mismatch_behavior: "error"` on each request, using the beta header `thinking-binding-controls-2026-08-01`. If it does neither, it must cover two paths: the 400 error, and invalid thinking reaching Claude with no error.